When a customer on an insurance-quote chat clicks "I'll be right back," the developer's code resends the unchanged conversation, asking for it to be kept for an hour. Customers who return later still trigger a request that finds nothing stored.

The workaround fails because of how prompt cache durations behave on the Claude API, where a stored prompt prefix lasts 5 minutes or 1 hour. Anthropic tested this on the Messages API with Claude Fable 5.1, Claude Opus 5.5, Claude Sonnet 5.5 and Claude Haiku 5.5. In a conversation cached at 5 minutes, a 1-hour request that added nothing read the 5-minute entries (31 of 31) but did not extend them to an hour. The same request 8 minutes later read nothing (12 of 12).

The resend should be dropped as an upgrade method. If long breaks are common, the developer can use the 1-hour duration from the first request.